A language school in Montreal runs conversation classes over Zoom, where teachers and students move between French and English within the same hour. Marc, who maintains the school's live captioning app, needs the transcript to be able to follow those changes.

The setting he needs is `enable_lid`, the boolean switch for Language Identification in a Zoom RTMS transcript media handshake. According to the RTMS data types reference in the Zoom plugin from Anthropic's knowledge-work-plugins repository, RTMS can automatically switch languages during transcription in two cases: when the handshake sets the switch to `true`, and when the handshake leaves it out.

```
enable_lid: true
```

Marc can include that setting or omit the field, and both allow switching. The value he has to avoid is `enable_lid: false`, because RTMS then stays on `src_language`, the fixed requested transcription language, and does not auto-switch.